To work out whether a change can invalidate reasoning on Claude Mythos 5.1, first ask where it lives. A change outside `system`, `tools` and `messages` is not compared, apart from the separate check on which model can read a block. A change to a message located before the last block from the Claude API's own threshold compaction is not compared either, since the check on `messages` restarts there. These are the boundaries of the preserved-thinking conversation check, and the Python script `prefix_diff.py` reports when its diff began at a compaction block.